**`defer_loading: true` on every tool**

`defer_loading: true` withholds a `tools` entry from the model until a `tool_addition` block surfaces it. Setting it on every entry makes a Claude Messages API request fail with a 400 error, with one exception: the request sends the `inline-tools-2026-09-15` beta header and `messages` contains a `tool_addition` block. The request is then accepted, but the first tool defined by value costs one full prompt cache miss. Leaving at least one tool non-deferred avoids both outcomes, and a tool search tool counts as non-deferred.